**Three misreadings of `response.Content` in the Anthropic C# SDK**

All three concern the reply to this request, where `client` is an `AnthropicClient`. It awaits `client.Messages.Create` with a `MessageCreateParams` that names the model, a `MaxTokens` value and one user turn.

```csharp
using Anthropic.Models.Messages;

var response = await client.Messages.Create(new MessageCreateParams
{
    Model = "claude-opus-5-6",
    MaxTokens = 16000,
    Thinking = new ThinkingConfigAdaptive { Display = Display.Summarized },
    Messages = [new UserMessageParam { Content = "Which is larger, 17 * 24 or 19 * 21?" }],
});
```

**"Each element is already a `TextBlock`."** The elements are `ContentBlock` values, and a `ContentBlock` is a union wrapper holding one of several variant objects. `.Value` unwraps it, after which LINQ can filter by type:

```csharp
foreach (var text in response.Content.Select(b => b.Value).OfType<TextBlock>())
{
    Console.WriteLine(text.Text);
}
```

Substituting `OfType<ThinkingBlock>()` selects the reasoning instead. The other route is the family of `TryPick*` methods, which narrow the union one block at a time.

**"The answer is the first element."** When a reply contains `ThinkingBlock` entries, they precede the `TextBlock`. Checking each block's type avoids relying on position:

```csharp
foreach (var block in response.Content)
{
    if (block.TryPickThinking(out ThinkingBlock? t))
        Console.WriteLine(t.Thinking);
    else if (block.TryPickText(out TextBlock? text))
        Console.WriteLine(text.Text);
}
```

**"Blank thinking text means my loop is wrong."** Check the request first. The display default is omitted, which leaves the thinking text empty, on Fable 5/5.1/5.2, Mythos 5/5.1/5.2, Opus 4.7+ and Sonnet 5+. The request above targets Claude Opus 5.6 and opts in with `Display = Display.Summarized`.